**Found a `CMA_RISK_DETECTION__SERVE` line in the `.env` of our Docker Compose deployment of self-hosted Claude Managed Agents. The settings file wins over that, doesn't it?**

It's the other way around. On Docker Compose, the `CMA_RISK_DETECTION__SERVE` line in `.env` overrides the `serve` setting under `risk_detection` in the settings file.

To turn off risk detection on the server, set `serve: false` under `risk_detection` in the settings file, delete the `CMA_RISK_DETECTION__SERVE` line from `.env`, and follow the Docker Compose restart step. Before any of that, have an administrator resume the paused agents that you want to run again. Once the feature is off on the server, the console can't resume them.